Rahul's documentation-lookup agent should stay on two websites, but he found it opening a third. His only safeguard was a sentence in the prompt.

The Anthropic TypeScript SDK's beta browser toolset (`browser_toolset_20260801`) has an option for this: `urlPolicy`, a function of the form `(ctx, url) => void`. The SDK runs it on the address of each `navigate` call before the driver sees the call, and an exception thrown from it refuses that call. When the option is left unset, `navigate` is not checked at all. The SDK ships no URL policy, so Rahul writes his own:

```ts
const browser = new MyBrowser(backend, { urlPolicy: examplePolicy(['example.com', 'iana.org']) });
```

`examplePolicy` is his function, and it returns a check that throws for any other host. The policy sees only the address the model asks for, not a redirect, a subresource or a navigation that a page starts.